Focus groups whose participants are digital twins, models of users trained on a company's own data, have five dedicated tools in Claude: `list_focus_groups`, `create_focus_group`, `add_focus_group_stimuli`, `get_focus_group_results` and `end_focus_group`. All five tool names appear in the Claude plugin marketplace listing for the august Digital Twins connector, which presents focus groups as one of its research formats.